**Q: Experienced with agents, new to Claude's advisor tool. Beyond asking the advisor for brevity, what gets the best cost for the quality?**

Combine the brevity line with guidance on when to consult. In the advisor tool (beta), an executor model calls a stronger advisor model. Anthropic found that a user-message line asking the advisor for short guidance raised the number of consults but lowered total cost, since each consult was shorter.

The strongest tradeoff pairs that line with the timing guidance in Anthropic's suggested system prompt for coding tasks. If you swapped in the alternative block for a Claude Haiku 4.5 executor on coding workloads, pair it with that instead. A close variant of the Haiku block cost roughly 4 percentage points of accuracy on an internal browse-comprehension benchmark.